**Meeting notes: should the frontier Claude tier be in our cost search?**

*Context.* We are reducing the cost of a document-summary feature on the Claude API, with an eval to measure quality. Candidate configurations sit in a grid: model tiers are rows ordered by capability, and effort notches are columns from low to high. Each model and effort pair is a cell.

*Proposal.* One engineer suggested adding the frontier tier, the one above the grid's default top row, as a candidate for the cheapest setup. The reasoning was that a stronger model tends to finish the same task in fewer tokens, so at low effort it can win on both price and score.

*Discussion.*

- The token saving is a measured direction with no fixed magnitude. It was observed at list prices on ordinary-sized tasks and varies by benchmark, so our eval has to verify it.
- We cannot rank tiers by cost in advance. Inside one tier, cost climbed with effort in every row of the two measured programs behind the method, but cost bands of different tiers can overlap.
- The frontier tier has a poor record as a bargain. It has repeatedly priced above the top row's medium-effort cell, and in one measured migration it came in at about 7× the configuration that finally won.

*Decision.* The frontier tier is treated as an extension outside the grid and used as a quality probe. That placement is provisional. The cost-plausibility screen, which projects a tier's low-effort cost on our workload, decides the question. The screen is one-sided: when the evidence is doubtful, the tier stays in the grid.

*Action.* Run the screen for the summary workload before fixing the list of rows.